**Removing a custom skill and its version history**

Every version of a custom skill goes away when the skill itself is removed, so a single call clears the skill and its whole history from the workspace. The only argument is the skill's ID, the `id` value returned when it was uploaded or listed. In the Anthropic Python SDK, as used in the Claude Cookbook's October 15, 2025 tutorial on custom Skills, that call is `client.skills.delete`, and SDK 2.x requires no beta header for it.

```python
client.skills.delete(skill_id)
```